Marta runs security for a regional logistics firm, and her calendar leaves no room for live events. She wants one session she can watch on her own time that explains how to govern AI systems that act on their own, and she doesn't want a product demo.

Anthropic's webinar "Secure the Advantage: A CISO's Guide to Agentic AI" fits that need. It is available on demand and is aimed at security leaders. The featured speaker is Jason Clinton, Deputy CISO at Anthropic; CISO stands for chief information security officer. Although Clinton uses Claude Cowork as one example, Anthropic says the session goes beyond any single product. The company describes it as "a working framework for how security leaders should be thinking about agent governance right now."